Write steps in the CI/CD play of Anthropic's AI-native SDLC playbook are pipeline jobs where Claude changes the repository: fixing lint, updating generated docs, or addressing review comments via @claude mentions. They come after the read-only steps and sit behind the existing gates. Whatever the agent writes arrives as a PR through branch protection, and the agent has no route to push to main. Execution is sandboxed as well: agent jobs run in containers under a network policy, use short-lived scoped tokens, and hold no production credentials by default.